# Forum thread: "Is the MCP connector only for Opus?"

**Question.** The sample I copied for the MCP connector uses `claude-opus-5-6`. Our app also runs other Claude models, partly through AWS. Can those requests reach remote Model Context Protocol (MCP) servers too? My old prototype sends `mcp-client-2025-04-04`, if that matters.

**Accepted answer.** Five model families work with the connector.

| Family | Supported model IDs |
| --- | --- |
| Haiku | `claude-haiku-5-5`, `claude-haiku-4-5-20251001` |
| Sonnet | `claude-sonnet-5-6`, `claude-sonnet-5-5`, `claude-sonnet-5`, `claude-sonnet-4-6` |
| Opus | `claude-opus-5-6`, `claude-opus-5-5`, `claude-opus-5`, `claude-opus-4-8`, `claude-opus-4-7`, `claude-opus-4-6`, `claude-opus-4-5-20251101` |
| Fable | `claude-fable-5-2`, `claude-fable-5-1`, `claude-fable-5` |
| Mythos | `claude-mythos-5-2`, `claude-mythos-5-1`, `claude-mythos-5`, `claude-mythos-preview` |

Compare your exact IDs with the table rather than going by family name. Two of the entries, `claude-haiku-4-5-20251001` and `claude-opus-4-5-20251101`, are listed with a date suffix.

On platforms, the AWS offering that has the connector is Claude Platform on AWS. The other three are the Claude API, Microsoft Foundry and Claude Models on Google Cloud (Anthropic managed). On all four the connector is in beta.

The header in your prototype does matter: `mcp-client-2025-04-04` identifies the previous version of the feature, which is deprecated. In the connector's feature metadata, the status is beta and the beta header is `mcp-client-2026-11-21`.

**Follow-up comment.** One more property for your notes: the connector is not ZDR-eligible, where ZDR stands for zero data retention. Standard retention policy applies to its data.